**Worked example: one tool call through the Claude API in Python**

This trace follows the question "Can you tell me the email address for customer C1?" through the Claude Cookbook customer service agent recipe (April 3, 2024), whose code uses `claude-opus-5-5`.

The first response in the recipe's sample output has the stop reason `tool_use`, the signal that Claude wants a tool executed. Its content holds a text block followed by a `tool_use` block, which is the structured request. That block has the name `get_customer_info`, the input `{'customer_id': 'C1'}` and the id `toolu_019F9JHokMkJ1dHw5BEh28sA`.

```python
while response.stop_reason == "tool_use":
    tool_use = next(block for block in response.content if block.type == "tool_use")
    tool_result = process_tool_call(tool_use.name, tool_use.input)
    messages = [
        {"role": "user", "content": user_message},
        {"role": "assistant", "content": response.content},
        {"role": "user", "content": [{
            "type": "tool_result",
            "tool_use_id": tool_use.id,
            "content": str(tool_result),
        }]},
    ]
    response = client.messages.create(
        model=MODEL_NAME, max_tokens=4096, tools=tools, messages=messages
    )

final_response = next(
    (block.text for block in response.content if hasattr(block, "text")),
    None,
)
```

The `next(...)` call skips the text and takes the first `tool_use` block only. `process_tool_call` is a dispatcher that compares the tool name in an if/elif chain. Its first branch applies here: `if tool_name == "get_customer_info": return get_customer_info(tool_input["customer_id"])`. The function returns John Doe's record.

The record goes back as a string in a `tool_result` block under the user role, tied to the request by `tool_use_id`. It follows the original question and Claude's own previous content.

The second response has the stop reason `end_turn`, so the loop exits. The last expression picks the first block with text, or `None` if there is none, and here yields: "The email address for customer C1 (John Doe) is john@example.com."